Identical API lists turn up twice across five families of Zoom Events permissions: access links, attendee actions, basic events, co-editors and email. The reason is that the Zoom plugin's classic OAuth scopes reference (`anthropics/knowledge-work-plugins`) gives each of these scopes in paired form. List events and Get an event, for instance, appear under both `zoom_events_basic:read` and `zoom_events_basic:read:admin`. The pattern is a plain scope name plus the same name ending in `:admin`.